The "Policy" tab under Organization settings > Plugins & skills is where skills are enabled for a Claude Team or Enterprise organization. Skills give Claude specialized knowledge and workflows, and they need two settings on that tab to be on: "Skills" and "Cloud code execution and file creation," which is also called "Code execution and file creation." Team plans have the feature enabled by default at the organization level. For Enterprise plans, an owner must check that both settings are enabled.